Before any code is written, a product manager at an online lender has to brief his team on the ways a support agent's view of a customer's form can be restricted during live help.

The Form Completion Assistant use case in the partner-built Zoom plugin, kept in Anthropic's knowledge-work-plugins repository, lists three privacy protection patterns for form assistance with the Zoom Cobrowse SDK. Full masking hides all sensitive fields completely, and it is the pattern marked as recommended. Partial masking shows only part of a value, such as the last 4 digits; it is not natively supported and needs a custom implementation. Contextual masking changes which fields are masked depending on the form section, and updating the SDK settings that way requires re-initialization in the current SDK version. His brief can start from full masking and note the extra work that the other two involve.